The Autodesk Fusion connector used by design-space-explore, a skill in Anthropic's Claude for Manufacturing plugin, cannot work at all in two situations: when Fusion isn't open, and when the customer uses Fusion's web client. No server-side fetch path exists to reach the model another way. In that case the skill says plainly that it cannot generate variants and names exactly what is needed, which is Fusion desktop with the document open.